**How do I undo my custom Claude Code launcher on Linux and go back to the normal setup?**

Replace your script at `~/.local/bin/claude` with a symlink to an installed version, and Claude Code manages that path again. The steps are the same on macOS. The `ln` command below overwrites your script, so copy it to another folder beforehand if you might want it later.

First see which versions are installed:

```bash
ls ~/.local/share/claude/versions/
```

Then create the link, putting one of the listed version numbers in place of `VERSION`:

```bash
ln -sfn ~/.local/share/claude/versions/VERSION ~/.local/bin/claude
```

Finish by running `claude doctor` and confirming that the launcher warning no longer appears.